**Adding a member to a workspace with the Claude API**

When a workspace needs a new member, the Claude API request is a POST to the workspace's `members` path, with the workspace's ID filled in for `{workspace_id}` and no user ID at the end of the URL. That request is called Create Workspace Member. It shares its path with List Workspace Members, as the two lines below show:

```
POST /v1/organizations/workspaces/{workspace_id}/members
GET  /v1/organizations/workspaces/{workspace_id}/members
```

The first line creates a member, while the second lists the members.